**Address, transport and secret failures in the Inference hooks connection test**

Four failure results of **Test connection** in Claude Enterprise Inference hooks point to setup problems in reaching the AI security server.

* **URL rejected:** the URL failed a structural check, so use `https://` on port 443.
* **Private or internal IP:** the host is a private or internal IP address, an IPv6 address, or `localhost`.
* **Transport error:** DNS resolution, the TLS handshake or the connection failed, or the hostname resolves to a private address.
* **Signing secret required:** no signing secret exists, so click **Generate secret** under **Request signing** and test again.